**Q: About to add a frontier Claude model as an advisor to our coding agent. Anything to test first?**

Two simpler baselines. Sweep effort on the executor, the cheaper model that runs the loop and would consult the advisor on hard decisions. Then price the stronger model running alone.

Anthropic's coding benchmark is the reason. The flagship advisor pairing landed about on the executor model's own effort curve, the line of score against cost as effort rises. The advisor bought roughly what more effort bought. Adding an advisor is an architecture change to your Claude API application, so it should beat both baselines on cost per completed task before you build it in.